Configuring data retention for individual workspaces is one of two steps open to certain organizations that want Claude Fable 5.2 or Claude Mythos 5.2; contacting the Anthropic account team is the other. These organizations need to act because, without express authorization from Anthropic, neither model is offered under their existing arrangement. The arrangement in question is legacy zero data retention, abbreviated Legacy ZDR.